`client.beta.vaults.credentials.create` in the Python SDK adds a credential to a Claude Managed Agents (beta) vault, the collection of credentials tied to one end user. Passing `"injection_location": {"header": True}` limits secret substitution to request headers:

```python
env_credential = client.beta.vaults.credentials.create(
    vault_id=vault.id,
    display_name="Notion API key for sandbox",
    auth={
        "type": "environment_variable",
        "secret_name": "NOTION_API_KEY",
        "secret_value": "ntn_your-secret-here",
        "networking": {
            "type": "limited",
            "allowed_hosts": ["api.notion.com"],
        },
        "injection_location": {"header": True},
    },
)
```

Although only `header` was sent, the returned `auth.injection_location` reports `header: True, body: False`, since every response carries both fields with their resolved values.